The held-out set in a hillclimb is the group of test cases kept apart while a Claude app is improved against an eval round by round. It must stay held out. The session that proposes changes must not see held-out content, and this restricts what a custom results page may display. Nothing that the page does show about a test case may feed into the next change.